The initiating-coverage skill's report template, in Anthropic's anthropics/financial-services repository, defines a research analysts block and a gray header bar for Page 1 of an equity research initiation report. The analysts block, at top left, gives each analyst's name, credentials, email and phone:

```
[Name], [Credentials (Ph.D., CFA, M.D., etc.)]
[Email] | [Phone]
```

The gray header bar opens the main content and states the rating, followed by the words "RECOMMENDATION / COMPANY UPDATE".